**Claude stopped because its task budget ran out. If I just tell it to keep going, does it get a clean slate?**

It gets a new turn with a fresh budget, with one caveat. Under the task budgets beta on the Claude API (header `task-budgets-2026-03-13`), the budget covers one agentic turn, and any user message without tool results begins a new one. This follow-up qualifies:

```json
{ "role": "user", "content": "Continue." }
```

The caveat is that, today, the countdown still counts history from earlier turns for as long as that history remains in the context. So the slate is not entirely clean: if the previous turn's messages are still in the context, they count toward the countdown that the model sees.